Picture a Claude API response that has been arriving steadily in a Go service for 14 minutes. With default settings, the Anthropic Go SDK lets it continue. The 10-minute attempt timeout covers only non-streaming Messages requests, and the default HTTP client's 10-minute limit covers only the wait for response headers, which came long ago. Had the data stopped for 5 minutes at any point after the start, the response would have failed under the default idle limit. That limit is adjusted with `option.WithStreamIdleTimeout()`, and a cap on the overall call comes from a context that has a timeout.